**I'm building search over our Claude session transcripts from the Compliance API. Text that Claude exchanged with a connector sometimes isn't where I expect. Where does it go?**

In some organizations, Claude can hand connector text over through a file rather than writing it into the conversation. In a remote session transcript, that text normally appears as extra `text` entries at the end of the `tool_result` block. This applies even to text that Claude sent out, which you would otherwise look for in the `tool_use` input. Index both tool inputs and tool results.

The entries can be missing in some cases, such as a denied call. Transcripts of local sessions, which run on users' machines, don't include them at all. The session endpoints are available only to Claude Enterprise organizations.